**Incident review: an unfamiliar MCP tool asked for approval**

*Setting.* A team runs an agent in Claude Managed Agents (beta) on the Claude API. It connects to a GitHub Model Context Protocol (MCP) server in order to read issues, using this entry in its `tools` array:

```json
{ "type": "mcp_toolset", "mcp_server_name": "github" }
```

*What happened.* During a session, an engineer was asked to approve a call to a tool that nobody on the team had reviewed. The server operator had added it after the agent was written.

*Why the tool was available.* An `mcp_toolset` enables every tool that its server exposes unless it is configured otherwise. The entry above restricts nothing.

*Why it did not run unattended.* The toolset's default permission policy is `always_ask`, which requires user approval ahead of each MCP tool call. The team had not changed it with `permission_policy`. On Amazon Bedrock the default policy differs, so the same approval step should not be assumed there.

*Fix.* The team turned everything off by default and named the two tools that the agent uses:

```json
{
  "type": "mcp_toolset",
  "mcp_server_name": "github",
  "default_config": { "enabled": false },
  "configs": [
    { "name": "get_issue", "enabled": true },
    { "name": "list_issues", "enabled": true }
  ]
}
```

With `default_config.enabled` set to `false`, anything the operator adds later stays off until someone reviews it and adds a `configs` line. The pattern also suited this agent for a second reason: the server offers many tools, and the agent needs only a few of them.